Knowing what to change in a transformation means finding where business processes break and deciding how to rebuild them. A report alone covers only the first part. Agentic process mining in Tessera AI, a Claude-powered product on the Claude Marketplace, is described by the vendor as doing both: it identifies the breaking points and proposes a redesign for them.